Rafael is a tenant administrator for a Claude for government deployment. A parks department has asked him which model and spending packages it can offer its staff, and he is in the tenant view looking for where to check.

Those packages are seat tiers, each of which sets the Claude models a user may access and how much the user may spend in a given period. Organization owners review and manage them on the **Tiers** page in the organization admin portal. As a tenant administrator, Rafael reaches that portal by clicking **Switch to org view** in the tenant view's footer, and then he goes to **People > Tiers**. The page lists the tiers available to the organization. If a tier he expects is missing, a switch below the list also shows the tiers that the organization has no seats on.